Next week is blocked out for tuning a slide-outline generator on the Claude API: change the prompt, score it, keep what helps, repeat. The developer checked the tests when she wrote them and would rather start immediately than lose an hour rechecking.

That loop is called a hillclimb, and Anthropic's eval health checklist is meant to be run once more before round 1 of it, as well as before the first full paid pass. The reason is compounding. A broken eval gives misleading numbers, and a hillclimb over it multiplies the misdirection: each round "improves" an artifact of the eval, and nothing real ships.

An hour of auditing up front routinely saves days of chasing phantom differences. She reruns the checklist over her cases, harness, metrics and grader on Monday morning, and begins round 1 afterwards.